**IZoomVideoSDKRawDataPipeDelegate**

`IZoomVideoSDKRawDataPipeDelegate` is the C++ interface that a class implements to receive video from the Zoom Video SDK's Raw Data Pipe, the frame-delivery mechanism on Linux. The partner-built Zoom plugin's guide in Anthropic's knowledge-work-plugins repository overrides two methods: one called with each YUV420 frame, and one called when status changes, where `RawData_On` means video started.

```cpp
class VideoRenderer : public IZoomVideoSDKRawDataPipeDelegate {
public:
    void onRawDataFrameReceived(YUVRawDataI420* data) override {
        // Receive YUV420 frame
    }

    void onRawDataStatusChanged(RawDataStatus status) override {
        if (status == RawData_On) {
            printf("Video started\n");
        } else {
            printf("Video stopped\n");
        }
    }
};
```